**Q: I administer Claude Code for Linux machines. Did 2.1.133 bring anything new for admins, say for nonstandard sandbox binary locations?**

Claude Code 2.1.133 added two admin-level features, and the first addresses exactly that. The managed settings `sandbox.bwrapPath` and `sandbox.socatPath` let you specify custom locations for the bubblewrap binary and the socat binary respectively. They apply on Linux and WSL.

The second feature is `parentSettingsBehavior`, an admin-tier key that accepts `'first-wins'` or `'merge'`. It concerns the `managedSettings` supplied through the SDK, known as the parent tier. With this key, admins can opt those SDK `managedSettings` into the policy merge.